The internal cost sheet in the Claude for Manufacturing plugin has delimiters of its own, distinct from those around a sendable customer quote or supplier package:

```
=== INTERNAL COST SHEET — NOT FOR CUSTOMER ===
…
=== END ===
```

Internal notes, assumptions about pricing policy, candidate supplier lists, what is paid today and the figures block all sit outside the sendable block. With both documents labeled explicitly, a reader never has to guess which one is which.